`owner_type=organization` is the filter to apply when listing plugins with the Plugins API to find the ones your organization published. Each result's `id`, which begins with `plugin_`, is the value needed to add that plugin to a Claude Tag Bundle, which loads plugins into Claude's Slack sessions. Having the ID isn't sufficient: the Claude Tag API (beta, Claude Enterprise only) rejects any plugin that fails the conditions for adding plugins.